**When Claude Code says it can't restart right now**

Jun is a student working through an assignment in Claude Code. A message about a restart appears, and he worries that his session has ended or is half broken, so he is about to close the terminal and begin again. The message is:

```text
Can't restart while work is running or Remote Control is connected
```

Nothing needs recovering. This Claude Code message means that the restart didn't happen and that the session keeps running as it was. The message itself gives the fix, so Jun reads it and follows what it says.

It differs from `Claude Code couldn't restart`, which appears when Claude Code was restarting itself, couldn't start the new process and exited with status 1. With the message Jun sees, his session is still open.